When a client engagement closes, a marketing agency's tool removes the matching Slack channel through the Claude Tag API. One removal fails with `400` and `slack_channel_enabled`, although nobody recalls turning Claude on in that channel.

```text
id: Claude is on in this channel; set `enabled` to false on the channel and then remove it
```

The code is returned when the channel's own setting or an inherited setting turns Claude on, so an inherited value is enough to block removal. The tool should set `enabled` to false on the channel and then remove it. The exception is an organization under a restricted compliance configuration, such as zero data retention, which can remove a channel while Claude is on.

The Claude Tag API is a beta for Claude Enterprise organizations only and needs the header `anthropic-beta: experimental-claude-tag-2026-10-21`.